A ticket at a solar-panel installer's software team says that the quote-preparation agent's tools should run asynchronously. The Go developer who picks it up opens the code that defines the agent, expecting to put the switch beside the model and the tool list.

The setting is called async tools, and Claude Managed Agents enables it on a session at creation. In the Go SDK, where Managed Agents sits under `client.Beta`, `anthropic.BetaSessionNewParams` has an `AsyncTools` field. It is a union, and setting `OfEnabled` to an empty `BetaManagedAgentsSessionAsyncToolsEnabledParams` turns the feature on:

```go
session, err := client.Beta.Sessions.New(ctx, anthropic.BetaSessionNewParams{
    Agent:         anthropic.BetaSessionNewParamsAgentUnion{OfString: anthropic.String(agent.ID)},
    EnvironmentID: environment.ID,
    AsyncTools: anthropic.BetaManagedAgentsSessionAsyncToolsParamsUnion{
        OfEnabled: &anthropic.BetaManagedAgentsSessionAsyncToolsEnabledParams{},
    },
})
```

He therefore edits the function that starts sessions and leaves the `client.Beta.Agents.New` setup call as it was.